**The "Allow access to the MCP connector" setting**

**Allow access to the MCP connector** is an organization setting on the **Capabilities** page of the Claude Console. It controls the MCP connector, the beta feature that lets Messages API requests reach remote Model Context Protocol (MCP) servers directly. The setting is on by default, and an organization admin can turn it off. A change can take up to an hour to apply. It exists only on the Claude API, Claude Platform on AWS, and Claude Models on Google Cloud (Anthropic managed).